**What's the Claude Console good for if my project is routing support tickets?**

It is a place to start building your ticket routing workflow and to evaluate it, so it serves both stages of early work. The Claude Console is at https://platform.claude.com/dashboard. For a proper evaluation, set clear thresholds first so you can tell what counts as a good result, for example 95 percent accuracy out of 100 tests, or a 50 percent average reduction in cost per classification (across 100 tests) from your current routing method. Have a sample set of historical support tickets ready for testing.